Asking for a drip campaign, nurture flow, onboarding series or email sequence to be created, designed, built or drafted is enough to invoke one particular skill in the Marketing plugin from Anthropic's knowledge-work-plugins repository. A user who prefers an explicit route can run the slash command `/email-sequence`, whose argument hint reads "[sequence type]". Both the plain-language request and the command lead to the same place, the skill called email-sequence.